**My HTTP wrapper marks `anthropic-version` as mandatory on every call. Does the Claude API really insist on it when I retrieve an organization invite?**

Not on this endpoint. For Get Invite (`GET /v1/organizations/invites/{invite_id}`), which retrieves one organization invite by ID, the `anthropic-version` header is defined as an optional string. The documented example request does include it, with the value `2026-10-21`:

```bash
curl https://api.anthropic.com/v1/organizations/invites/$INVITE_ID \
    -H 'anthropic-version: 2026-10-21' \
    -H "Authorization: Bearer $ANTHROPIC_API_KEY"
```

Your wrapper can keep sending the header to match that example, but the Get Invite endpoint lists it as optional rather than required.